Reviewing a teammate's setup, a platform engineer sees that one configuration file gained two new lines and the other gained only one. He suspects a step was skipped.

Nothing is missing. According to the CLAUDE.md of the Eval-Driven Agent Development workshop, in the GitHub repository anthropics/cwc-workshops, Claude Managed Agents agents are versioned but environments are not. After each resource is created with the `ant` CLI, values from the output are recorded at the top of its YAML file. The agent definition, `resources/agent.yaml`, receives both `id` and `version`:

```diff
+ id: agent_abc123...
+ version: 1
  name: workshop-pptx-01-polish
```

The environment definition, `workshop-pptx.environment.yaml`, receives only the returned `id`, since an environment has no version to record. The teammate's files match what the workshop tells Claude to write.